One stream of data from Claude Desktop reaches only an endpoint that the organization chooses, with nothing stored by Anthropic. In an Enterprise Admin Console deployment, an administrator sets that endpoint by configuring a collector, which is done on the **Telemetry & updates** page and must use an `https://` endpoint. The stream that the collector receives is the OpenTelemetry export.